**Q: Same computer use request, same model (Claude Opus 5.5): fine on Amazon Bedrock, 400 on Google Cloud. Why?**

Your request most likely declares the earlier `computer_20251124` tool, and support for it on Claude Opus 5.5 differs by platform. Amazon Bedrock still accepts it. Google Cloud and the Claude API do not: there, Claude Opus 5.5 accepts only the computer toolset, and `computer_20251124` returns a 400.

For Google Cloud or the Claude API, replace the old entry with this one, which has no `name`, no display dimensions and no beta header:

```json
{"type": "computer_toolset_20260801"}
```

The agent loop changes too. Calls arrive named after member tools such as `left_click`, and each `tool_result` must echo `"toolset_name": "computer"`. Remove the old entry, since both forms can't share a request.